Nadia has written many Read and Edit permission rules in Claude Code. She now needs patterns that limit where the `/cd` command can move her session, and she assumes her gitignore habits will transfer unchanged.

They transfer only in part. `Cd` path patterns share the `//`, `~/`, and `/` anchors from Read and Edit rules, but matching is anchored to the whole directory path rather than gitignore-style. Three points decide what a pattern covers:

- `*` matches exactly one path segment.
- `**` matches across segments.
- A trailing `/**` also matches its named root.

To allow her projects folder and everything under it, she writes:

```json
{
  "permissions": {
    "allow": ["Cd(~/projects/**)"]
  }
}
```

Any `Cd` allow rule puts `/cd` in allowlist mode, so targets that match no allow rule are refused.